**Q: Is there a way to get at Risotto from inside Claude?**

Yes. Risotto is available as a plugin in the Claude marketplace, listed at claude.com/marketplace/plugins/risotto. The listing sums up its purpose in one line: "Run Risotto tools and search tickets and knowledge". In practice, that means someone working in Claude can have Risotto's tools run and can search Risotto tickets and knowledge from there. The listing page has an "Add to Claude" button, and it names the tools that the plugin provides, including list_tickets, search_knowledge and execute_tool.